**Two clusters, both run by our own platform team. The newer one has SPIRE Agent and the older one doesn't. Must we roll SPIRE out everywhere before pods can call the Claude API?**

No. Workload Identity Federation (WIF) gives a self-managed Kubernetes cluster two routes to the Claude API, and each cluster can take the one that fits it.

- **Cluster with SPIRE Agent:** pods present a JWT-SVID, a signed JSON Web Token whose `sub` claim is the workload's SPIFFE ID. Anthropic also requires `iss` and `iat`. SPIRE fills `iss` from the `jwt_issuer` server setting and sets `iat` automatically.
- **Cluster without SPIRE:** pods authenticate with the cluster's native projected service account tokens.

Your older cluster can therefore use its own projected tokens while the newer one uses JWT-SVIDs.